**Why a managed local MCP server disappears from all devices**

A local MCP (Model Context Protocol) server can vanish from every Claude Desktop device because of a mistake in its per-system settings. The v5.1231.0 (2026-11-10) notes described two such mistakes for an entry lacking its own `command`. Setting `args` or other values for `win32`, `darwin` or `linux` without a `command` beside them caused the drop. So did using any other system name, like `windows`, except where all three valid names carried a `command`. Both checks concern `platformOverrides` inside `managedMcpServers`. Plugins' MCP tools are blocked as well once no entry in that list survives.